# Troubleshooting: a key had a problem, but no webhook arrived

**Applies to:** organization webhooks (beta) on the Claude API, with an endpoint subscribed to `external_key.failed` and `external_key.recovered`, the events for customer-managed encryption keys (CMEK) held in your key management service (KMS).

**Symptom:** A key stopped working or came back, and the matching event never reached your endpoint.

**The key saw no traffic.** Anthropic notices a refusal only when a request uses the key, so an idle key might produce no `external_key.failed`. Recovery depends on traffic too. If nothing uses the key within about a day of the last refusal, Anthropic stops waiting for a success, and `external_key.recovered` might never come.

**The KMS was down or timed out.** An outage doesn't count as a refusal, so you might receive neither event.

**Other organizations were hit at the same moment.** When keys at several organizations begin failing at about the same time, the cause might lie with Anthropic or a cloud provider. Both events and the notification emails might be missing.

**The failed key protects the endpoint itself.** If your default workspace's encryption key fails and it encrypts the endpoint's name, description, or signing secret, every event might be missed until the key works again. That includes the `external_key.failed` event for this very key.

**What to change:** Add signals that don't depend on these events. Alert on the three Messages API errors `cmek_key_disabled`, `cmek_key_network_blocked`, and `cmek_key_unreachable`, and catch up on missed events at a regular interval. Once you have fixed a key, validate it again and retest each workspace that uses it, without waiting for `external_key.recovered`.